A refusal to start is how the Claude Tag gateway sample in anthropics/claude-tag-wif-gateway-sample responds to a malformed list of token issuers. Issuer URLs have to use https and cannot end in a slash. At request time, matching is exact: a token passes the issuer check only when its `iss` claim is identical to a listed URL. Signing keys are held per issuer, each set retrieved through that issuer's own discovery document. These rules govern the accepted issuer list, which is set through `CLAUDE_TAG_ISSUER` or `CLAUDE_TAG_ISSUERS`.